**Keeping a participant list current in a Zoom Video SDK web app**

An app on the Zoom Video SDK for Web needs to learn when people join, when they leave, and when details such as a name, mute status or video status change. Each such notice comes as an array of participants, not as a single user object, and the handler iterates over it, using `user.userId` and `user.displayName` as needed. As the Zoom plugin's guide shows, joins arrive through `user-added`, departures through `user-removed`, and changed details through `user-updated`.

```javascript
client.on('user-updated', (payload) => {
  payload.forEach(user => {
    console.log('Updated:', user);
    updateParticipantUI(user);
  });
});
```